# Questions and answers: talking to a Claude Code session from the Claude app

**What can I do with a cloud session that is already running?**
Open it in the Claude app for iOS or Android. A cloud session is a Claude Code session on cloud infrastructure, and from the app you can check how far it has come, answer what Claude has asked, or point it in a different direction.

**Can Claude look after a pull request for me?**
Yes. In a cloud session, tell Claude to watch the pull request, and it can fix CI failures or address review comments as they come in.

**How do I start a voice call?**
Look at the empty message box. If a voice button appears next to the microphone, tapping it starts the call.

**I photographed a whiteboard sketch. Will a session on my computer receive it?**
It will when you are connected through Remote Control, the feature that links the app to a Claude Code session on your own machine. Claude sees the photo as part of the message you send. In addition, Claude Code saves a copy under `~/.claude/uploads/` and gives Claude the file path, so Claude can place the image in files it creates.

**What happens to an attachment that is not a photo, such as a log file?**
In a Remote Control session, Claude Code downloads the file to your machine. Claude then receives it as an `@` file reference.